**`/init` in Claude Code**

`/init` is the Claude Code command that generates a starting `CLAUDE.md`, the markdown file that Claude automatically reads at the start of every session in that directory. It can be typed in any project:

```
/init
```

Claude explores the codebase and drafts the file, covering build commands, test commands, a structure overview and any conventions it detects. The result is a draft, so it should be reviewed, stripped of anything inaccurate and then committed.